The newest eligibility list is the one a platform offering Enterprise Frontier Safeguards (EFS) uses for customers it hasn't yet given an eligibility mark, so the platform checks for new versions of the list. Customers already served are treated differently. One who was eligible when the platform first served them with EFS stays eligible even after coming off the list, unless Anthropic tells the platform otherwise.